Get Claude Code Usage Report is a Claude API endpoint that retrieves usage metrics for Claude Code users, aggregated by day. According to the Claude API beta reference, the data enables organizations to analyze developer productivity and to build custom dashboards. The request uses the GET method.

```
GET /v1/organizations/usage_report/claude_code
```